**One fixed label for the company, another label per client**

A consulting agency's shared proxy routes traffic by an organization ID sent with each request. Tobias, the administrator, also wants requests to carry the code of whichever client a consultant is working for, and that code changes from one conversation to the next.

These are two different settings in Claude Desktop on third-party (3P). For the fixed value, he uses `inferenceCustomHeaders`, which sends additional HTTP headers on every inference request, for tenant routing, org IDs and similar purposes. That key applies to all inference providers, not only to an LLM gateway.

The client code belongs elsewhere, because it differs by chat, task or Code session. For such a value, Tobias gives a tag a `header`, and the app sends that value instead of one fixed string for everyone.